**Auditing a policy for beta permissions on Claude Platform on AWS**

Someone reviewing an AWS IAM policy might look for a permission that separately allows beta API usage on Claude Platform on AWS. There is nothing extra to find or to add. Authorization follows the route being called, so whichever action already permits the call, such as `CreateInference` for `POST /v1/messages`, also permits its beta variant. The request header involved in those beta variants is `anthropic-beta`.